Rafael, a planner at a small agency, drafts several advertising plans for a car dealership client and has to weigh them against each other. He asks a colleague whether any plugin for Claude has tools for creating plans as well as comparing them.

His colleague points to Funnel, a cross-channel marketing analytics plugin in the Claude marketplace. Its listing names six media plan tools:

```
measurement_list_media_plans
measurement_get_media_plan
measurement_get_media_plan_run_status
measurement_get_media_plan_projected_results
measurement_compare_media_plans
measurement_create_media_plan
```

The last two match Rafael's question by name, one for comparing media plans and one for creating a plan. The others refer to listing plans, getting a plan, getting its run status and getting its projected results. The listing provides the names without descriptions. These six are among the 13 Funnel tools prefixed with `measurement_`.